**Two keys that end saved approvals on SSH hosts**

`mcpPersistentAlwaysAllowEnabled` and `mcpWriteToolsAlwaysAllowEnabled` are Claude Desktop on 3P keys that affect the **Always allow** approvals saved for managed MCP server tools in Code sessions on SSH hosts. If either is `false`, Claude Desktop neither keeps nor uses these approvals. Their scope diverges in Claude Desktop 20.12914.0 or later: `mcpWriteToolsAlwaysAllowEnabled` no longer affects tools that the server marks as read-only, whereas `mcpPersistentAlwaysAllowEnabled` set to `false` still ends the approvals for all tools.